**Q: Claude made me a slide deck. How do I share it, and can I tweak the layout myself?**

According to Anthropic's September 16, 2026 announcement, anything made with Claude Design (visual work), Claude Slides (presentations), or Claude Docs (documents) lives at one shareable link, and that link can be opened on a phone. There are two ways to make a change. You can select an element and move it yourself, or you can tell Claude what you want changed. All three tools were in beta on paid plans when Anthropic announced this, and Enterprise admins chose when to turn them on.